A nonprofit looking for a lower price on Claude should consider the Team or Enterprise plan, because those are the plans on which eligible nonprofit organizations can receive discounted pricing. Individual subscriptions such as Pro, Max and Ultra come with no standard discount. Anthropic describes the offer for these organizations under the name Claude for Nonprofits.